Model availability in Claude in Microsoft Foundry depends on the hosting option, which is picked when the deployment is configured. The Hosted on Anthropic option covers all Claude models available on Microsoft Foundry. The Hosted on Azure option covers a smaller set, made up of some Opus, Sonnet, and Haiku models. A Claude model can therefore be offered on Microsoft Foundry without having Azure hosting.